A business intelligence developer adds up seven daily results by hand, then requests the same week as one range. Some columns match his sums, and the counts of distinct conversations do not.

This is how rollup mode works in the Claude API's Get Connector Usage endpoint, `GET /v1/organizations/analytics/connectors` (Claude Enterprise plan, API key with the `read:analytics` scope). Rollup mode, enabled by `starting_date`, aggregates a whole range into one row per entity. Addable counters are summed across days, but a distinct count is never summed where summing could double-count.

A field's range value is recomputed exactly over the window, approximate with typical error under 2%, null, or, for creation-event counts whose per-day values cannot overlap, an exact per-day sum. Each field's own description says which applies. For instance, `distinct_conversation_connector_used_count` is approximate in date-range mode and null on aggregated rows where a distinct count cannot be computed.